**Q: We run a lot of ELISAs and I'm sketching a spreadsheet layout for the results. Which headers does the instrument-data-to-allotrope skill treat as standard for that kind of data?**

Plate reader and ELISA data share one standard set of thirteen columns in the skill's flattening guide, which is part of Anthropic's Bio-Research plugin and describes converting hierarchical ASM JSON into flat CSV tables:

```
plate_id, well_position, sample_type, sample_id, absorbance, absorbance_unit,
concentration, concentration_unit, dilution_factor, cv_percent,
analyst, measurement_datetime, instrument_serial_number
```

The first four columns identify the plate, well, sample type and sample. Both `absorbance` and `concentration` are followed by a `_unit` column. After `dilution_factor` and `cv_percent` come three metadata columns that repeat on every row: `analyst`, `measurement_datetime` and `instrument_serial_number`.